Some flows in the Claude Office add-in's direct cloud setup are authenticated with the user's Entra ID token, which the add-in acquires itself. Calling AWS Bedrock is one of them. Per-user configuration is another, whether it comes from a bootstrap endpoint or from extension attributes. An admin working through `/claude-for-msft-365-install:setup` who chooses Bedrock, per-user config or both needs the generated manifest to include `entra_sso=1`.